A contractor named Tomasz inherited a half-finished Claude Desktop extension that wraps a locally installed database tool. He has been guessing at field names in its metadata file and wants an authoritative list, plus a working sample to compare against.

The extension is an MCP Bundle (`.mcpb`), a zip archive with a local MCP server and a required `manifest.json`. His references all live in the `modelcontextprotocol/mcpb` repository on GitHub:

- The MCPB Manifest Spec gives the full schema with all fields: https://github.com/modelcontextprotocol/mcpb/blob/main/MANIFEST.md
- The `examples` directory holds example manifests from real-world implementations: https://github.com/modelcontextprotocol/mcpb/tree/main/examples
- The CLI documentation is the command reference for the MCPB CLI: https://github.com/modelcontextprotocol/mcpb/blob/main/CLI.md

Tomasz checks each field against the spec, compares his file with an example manifest, and looks up `mcpb init` and `mcpb pack` in the command reference before he rebuilds the bundle.